Priya maintains an open-source Model Context Protocol (MCP) server. While searching for how to pre-fill form values, she found a proposal and wondered whether she could code directly against it.

The document is SEP-1034, "Support default values for all primitive types in elicitation schemas". Elicitation is the MCP mechanism that lets a tool request information from the user on demand. Tapan Chugh created this Standards Track proposal on 2025-07-22, and it has reached Final status.

Final status means the text is preserved as a historical record of the design as accepted. Changes made to the protocol after finalization do not appear in it. Priya can read SEP-1034 to understand why defaults were added and what was agreed, but for authoritative requirements she should check the current MCP specification and its changelog.